Before his team adopts a fraud prevention integration for Claude, a platform engineer wants the complete list of operations it exposes, so he can tell colleagues what to expect.

The integration is the Fingerprint connector for Claude (the Fingerprint MCP Server), and its listing shows ten tools:

- `create_api_key`
- `create_environment`
- `get_api_key`
- `get_current_time`
- `get_event`
- `list_api_keys`
- `list_environments`
- `search_events`
- `update_api_key`
- `update_environment`

Going by the names, four tools concern API keys and three concern environments. Two concern events, `get_event` and `search_events`, and `get_current_time` stands alone. The spread lines up with the listing's summary of the connector: querying identification events and managing a Fingerprint workspace in order to detect bots, account takeovers and suspicious activity.